**We suspended a user on our side. How do I record that on their Claude API user profile?**

Call the Update User Profile endpoint and set `account_status` inside `external_user_details`, the object that holds details about the entity as your platform states them:

```bash
curl https://api.anthropic.com/v1/user_profiles/$USER_PROFILE_ID \
    -H 'Content-Type: application/json' \
    -H 'anthropic-version: 2026-10-21' \
    -H "Authorization: Bearer $ANTHROPIC_API_KEY" \
    -d '{"external_user_details": {"account_status": "suspended"}}'
```

`$USER_PROFILE_ID` is the profile's `uprof_...` ID. The request is a POST and a partial update, so the other details and fields remain as they were. Note that `external_user_details` isn't accepted under the legacy `user-profiles-2026-03-24` and `user-profiles-2026-08-18` beta headers.